The sanity check in the legal-clinic `deadlines` skill (Anthropic's claude-for-legal repository) compares the date a student enters in `due:` with the triggering-event date plus the typical range for that `type:`, if the loaded band file has one. A date inside the range is written without comment. A date outside by a material margin stops the write, and the student is asked to re-check against the cited rule and the jurisdiction's computation-of-time rule. If the student confirms it is correct, because of a local rule exception, atypical triggering event, tolling or waiver, the entry is added as-is.